**Why Claude answered a transcript that no person tagged it on**

A call recorder posts a transcript in a project channel, no teammate mentions Claude, and Claude still replies with the notes. Two conditions explain this. The recorder puts @Claude in each transcript post, and the channel has proactive replies enabled. In Claude Tag, the setting that enables proactive replies for a channel is named Respond automatically.